**Any real numbers on what a thinking budget change does to the prompt cache?**

Yes, from a three-request conversation on Claude Sonnet 4.6 using extended thinking (a fixed `budget_tokens`, deprecated on that model), with a cache breakpoint in the first message.

| Request | `budget_tokens` | Cache write | Cache read |
| --- | --- | --- | --- |
| 1 | 4,000 | 1,370 | 0 |
| 2 | 4,000 | 0 | 1,370 |
| 3 | 8,000 | 1,370 | 0 |

The first call stored 1,370 tokens. The second kept the budget at 4,000, read all 1,370 back, and wrote nothing. Doubling the budget to 8,000 on the third call produced no read at all, and the 1,370 tokens were written again.